**Q: My RNA and ATAC objects don't have quite the same cells. I assume `analyze_multiome` keeps everything and fills in the gaps?**

No, it drops any cell that is missing from either object. `analyze_multiome` is the complete pipeline function in the MultiVI reference of the scvi-tools skill, part of the bio-research plugin in anthropics/knowledge-work-plugins. Before any other processing, it intersects the cell names (`obs_names`) of the two AnnData objects and subsets both to that shared set:

```python
common_cells = adata_rna.obs_names.intersection(adata_atac.obs_names)
adata_rna = adata_rna[common_cells].copy()
adata_atac = adata_atac[common_cells].copy()
```

Each subset is taken with `.copy()`. After these lines, only cells measured in both modalities, RNA and ATAC, remain for preprocessing and training. MultiVI as a model can handle RNA-only or ATAC-only cells, but this particular function works on common cells only.